**Q: Our platform team wants a checklist. What has to exist in our AWS account before we run the Claude apps gateway Terraform module?**

A: The module in `examples/gateway/aws/terraform` of anthropics/claude-code expects these AWS prerequisites:

- A VPC with two or more private subnets in different availability zones, and NAT egress.
- An ACM certificate for your internal gateway hostname.
- Bedrock model access enabled in the console, with the one-time use case form submitted. Cross-region `us.anthropic.*` profiles need model access in each region that the profile spans.

If several people will share the deployment, set up a remote backend for Terraform state too. The state holds secrets, so never commit it.